**If I let the Claude for commerce merchant agent dig through our sales data, could it modify records or run some endless query?**

The blueprint's analysis delegate is bounded on both counts. The delegate is an optional helper that the merchant agent can use for performance questions, and it runs only read-only queries, under a time budget and a size budget.

The questions in scope are the ones an operator asks about the business: why a metric moved, which segment drove the move, and how the store is pacing against a comparable period. To see the delegate working, open the retail example, whose merchant portal runs it over a SQL view of fictional data.